**Stop reason checks for structured outputs in batches**

The stop reason on a `succeeded` result deserves a look whenever a Claude Message Batch request uses structured outputs, the feature that has responses follow a schema you supply. A `succeeded` type alone does not guarantee a match: in rare cases the result might not fit your schema. On models later than Claude 5.5, a stop reason can tell you when that has happened, so read the message's `stop_reason` before using the result.